**Short list, please: when can Anthropic keep records that our CMEK doesn't cover?**

With a customer-managed encryption key (CMEK), Anthropic may preserve specific records under Anthropic-managed encryption, outside your key, in three narrow cases:

1. **Legal requirement.** The law requires Anthropic to retain the records, as with material reported to NCMEC under 18 U.S.C. § 2258A.
2. **Exigent risk of serious harm.** Examples are CBRNE weapons development, offensive cyberattacks, and imminent threats of violence.
3. **Terms violations.** Violations of Section D.4 of Anthropic's Commercial Terms of Service, or of equivalent terms in your other applicable agreement with Anthropic.

Separately, safety screening metadata, such as pattern identifiers and match indicators, is retained under Anthropic-managed encryption. It isn't conversation content.